An agriculture company's agent on Claude Managed Agents reads sensor alerts from an MCP server under its own identity. The server is moving to a new address, and the developer looks for a way to edit the stored URL.

The credential involved is a `wag` credential, used for workload authorization grants (WAG), a by-request beta on the Claude API. Its `auth` object has `type` set to `wag`, an `mcp_server_url` holding the server's `https` URL as declared on the agent, and two optional fields, `scope` and `aud_tenant`:

```json
{"type": "wag", "mcp_server_url": "https://mcp.example.com/mcp", "scope": "alerts:read"}
```

None of these fields can be edited, because they are immutable. To point at the new address, he replaces the credential with one whose `mcp_server_url` matches the URL declared on the agent. Changing `scope` or `aud_tenant` takes a replacement too.